**Per-member chat activity inside one project**

To see how much each member chatted on claude.ai within a single project, a Claude Enterprise organization can restrict every row to that project. Session figures carry no information in this view: sessions have no per-project measurement, so all counts under `chat_cowork_unified_metrics.sessions` read 0. The same request must not use `group_by[]` or filter on `rbac_group_id`. The Claude API provides this view through the `project_id` dimension of `filter[]` on List User Activity.

```http
GET /v1/organizations/analytics/users?date=2026-02-10&filter[]=project_id:claude_proj_...
```